Windsor.ai is a plugin listed in the Claude marketplace at claude.com/marketplace/plugins/windsor-ai-connector. According to its listing, the plugin lets a user ask Claude about data from 350+ sources in one chat and then make changes to campaigns, posts and listings. The listing names Instagram, Meta Ads, Google Ads, Google Analytics, Google Search Console, Google Business Profile, YouTube, TikTok and LinkedIn among those sources, and sums up the plugin's job as reporting on them and managing ads and posts.